**Q: We put an authenticating proxy in front of Amazon Bedrock and use our own IdP. Do users get a login prompt every time the token expires?**

No, expiry alone doesn't trigger a prompt. With identity provider sign-in (`inferenceIdpOidc`) in Claude Desktop on 3P with Amazon Bedrock, the app renews an expired token silently. It prompts the user again if the renewal fails.

At first launch, the app shows a sign-in page, and the user signs in at your organization's identity provider. This approach is meant for your setup: the proxy calls Amazon Bedrock with its own AWS credentials, devices have no prerequisite, and per-user identity is tracked at the proxy.